**The `"document"` content block type**

`"document"` is the value that a content block's `type` field takes when the block carries a PDF to Claude through the Claude API. A content block is one item in the list that makes up a message's content. Images use `"image"` in the same field, so a PDF block differs from an image block on its first line. In this Python example, `file_bytes` is the PDF encoded as a base64 string.

```python
{
    "type": "document",
    "source": {
        "type": "base64",
        "media_type": "application/pdf",
        "data": file_bytes,
    },
}
```